**Calling `client.beta.sessions.update` with both arrays**

`client.beta.sessions.update` takes a session ID and an `agent` dictionary in the Python SDK for Claude Managed Agents (beta). The call below leaves the session with two tool entries, the agent toolset and an MCP toolset, and with one MCP server named `linear`. Each array overwrites its previous value completely. The session has to be `idle` and free of open workflow runs.

```python
client.beta.sessions.update(
    session.id,
    agent={
        "tools": [
            {"type": "agent_toolset_20260401"},
            {"type": "mcp_toolset", "mcp_server_name": "linear"},
        ],
        "mcp_servers": [
            {"type": "url", "name": "linear", "url": "https://mcp.linear.app/sse"}
        ],
    },
)
```